A data engineer often asks Claude Code for comparison tables a dozen columns wide. He used to stretch his terminal across two monitors to read them, and he lost track of which screenshots he had shared earlier in a conversation.

Claude Code 2.1.354, released December 21, 2026, added help for both in fullscreen. Wide tables and code blocks gained horizontal scrolling with the mouse, except on third-party providers. Anyone who prefers wrapped lines can switch scrolling off:

```bash
export CLAUDE_CODE_HORIZONTAL_SCROLL=0
```

The fullscreen transcript also gained image thumbnails in iTerm2 3.7.9 and later. Thumbnails were excluded in tmux and on third-party providers. He normally runs everything inside tmux, so to see them he has to start Claude Code in iTerm2 outside tmux, on version 3.7.9 or newer.